**Chat Channels scopes in Zoom Team Chat**

The Chat Channels table in the granular OAuth scopes reference of the partner-built Zoom plugin for Claude (anthropics/knowledge-work-plugins) maps channel endpoints to scopes. "Create a channel" uses `team_chat:write:user_channel`. "Get a channel" uses `team_chat:read:channel`, "Update a channel" uses `team_chat:update:channel`, and "Delete a channel" uses `team_chat:delete:channel`. "List user's channels" uses `team_chat:read:list_user_channels`. An `:admin` variant is listed for each of the five.